An instructor preparing a coding-bootcamp workshop has students arriving with three backgrounds: Python, TypeScript and Ruby. The exercise is a trivia-quiz agent, and she expects to print three separate cheat sheets for where to start.

A single sheet covers the entry points, because the Anthropic SDKs for Python, TypeScript and Ruby spell them identically for Claude Managed Agents, which those SDKs support in beta:

```
client.beta.agents
client.beta.sessions
```

The first path is for agents and the second is for sessions. Both sit under `beta`. The shared spelling concerns these namespaces, so students should still check method signatures or parameter shapes in their own language's repository: `anthropic-sdk-python`, `anthropic-sdk-typescript` or `anthropic-sdk-ruby`. A student using Java would write `client.beta().agents()` instead, and one using Go would write `client.Beta.Agents`.